Two configurations of a database-tuning assistant run side by side on Claude Sonnet 5.5. One uses a higher effort setting, and its activity panel shows noticeably fewer status notes, especially on jobs that chain many queries. The developer suspects a rendering bug.

This pattern is expected. The notes are progress updates, the brief messages that Claude writes between tool calls, and Claude Sonnet 5.5 produces fewer of them at higher effort and during long chains of calls. The remedy starts in the system prompt, which should state when updates are wanted, such as before the first tool call and at the end. When a turn stays quiet anyway, the app can count silent tool-calling steps and send a turn-scoped system message requesting an update.

Seeing the notes requires the Messages API beta `thinking-display-updates-2026-08-18` and `thinking.display` set to `"updates"`.